A backend developer keeps seeing his assistant send badly formed requests to his company's tools, and he asks what other teams found when they compared models. One account comes from Vapi, whose Composer agent builds voice agents by invoking tools. Vapi had tested Claude Opus, Sonnet and Haiku alongside other providers' models. Its CEO, Jordan Dearsley, said: "Claude's function-calling behavior under the kinds of agentic workloads Composer runs is meaningfully more reliable than alternatives we have tested." He tied this to the schema, the structure a tool call must follow: "When Composer needs to invoke a tool to update an assistant's prompt, add a new squad member, run a simulation, or pull a call log, Claude gets the schema right on the first try more consistently." The claim is Dearsley's and covers Composer's workloads and the alternatives Vapi tested.